**Q: I'm approving a ticket that disables Anthropic Human Review on a production workspace. The author wrote "no functional impact." Is that believable?**

Send it back until four Claude Platform features have been checked. Anthropic Human Review is the setting that lets a small Anthropic team review what automated safety monitoring finds, and switching it off affects more than review:

- App Attest doesn't work in the workspace.
- Claude Managed Agents dreams stop there.
- Claude Managed Agents sessions can stop, both new ones and those that already exist.
- The Batch API is unavailable in that workspace if your organization has a Legacy Zero Data Retention (ZDR) arrangement. Without such an arrangement, it remains usable.

"No impact" on these four holds only if the workspace depends on none of them.